Daniel, a computer science student, has two working Go functions that fetch weather data and an empty `main()`. He wants Claude for Desktop to use those functions, and he doesn't know what the first line of the program should create.

What he needs is a server object from the MCP Go SDK. MCP is the Model Context Protocol, and an MCP server is the program that offers tools to a host such as Claude for Desktop. After importing `github.com/modelcontextprotocol/go-sdk/mcp`, he calls `mcp.NewServer` with an `mcp.Implementation`, which sets the server's name and version:

```go
server := mcp.NewServer(&mcp.Implementation{
	Name:    "weather",
	Version: "1.0.0",
}, nil)
```

This matches the MCP weather tutorial for Go, which passes `nil` as the second argument and requires Go 1.25 or higher. The returned `server` value is what Daniel then passes to `mcp.AddTool` for each function, and what he starts with `server.Run`.